**Fallback model handling in the Python Claude Agent SDK**

Fallback model handling is a reliability feature that version 0.1.7 of the Python Claude Agent SDK added. When the primary model is unavailable, the SDK automatically uses a fallback model in its place. The addition brought the Python SDK to parity with the TypeScript SDK on this behavior.